Requests are piling up on the desk of Tomás, the only backend developer at a young fintech company. Recruiting wants a tool, marketing wants a tool, and the founder wants one too. He can't maintain a separate build for each.

Anthropic's article "Building AI agents for startups" (November 3, 2025) advises against that pattern. Under the idea of multi-purpose capabilities, it tells startups to "Build foundational agent capabilities that tackle multiple problems rather than creating separate solutions for each need." An AI agent here is a system that carries out business processes autonomously with human oversight. Applied to Tomás's queue, the advice is to look for what the requests have in common and build that underlying capability once, so that it serves several teams, instead of writing a new solution every time a need appears.